Following a setup guide step by step, a developer at an esports tournament platform reads https://code.claude.com/docs/en/zero-data-retention and finds that it doesn't match the company's account. Half of the team uses Claude Code with API keys under the company's legacy zero data retention (Legacy ZDR) arrangement, and the other half signs in through Claude Enterprise.

Two distinct offerings are involved. That page applies to Claude Enterprise organizations only. Claude Code on Claude Enterprise is not covered by Legacy ZDR and has a separate ZDR offering of its own, available only to qualified accounts on Claude Enterprise, which Anthropic must enable separately. The teammates using API keys from a Commercial organization fall under Legacy ZDR. For those on Claude Enterprise, the company needs to qualify and have Anthropic enable the separate offering; the existing arrangement does not carry over.